**Letting an editor change the wording without touching JSON**

At a regional news site, an editor keeps asking to tweak how the article-digest agent is instructed. The prompt sits as an escaped string inside a setup script, so every edit goes through a developer.

With `ant apply` (Anthropic's `ant` CLI, 2.18.0 or later), a Claude Managed Agents agent is a Markdown file such as `agents/summarizer.md`. The YAML frontmatter is the agent config, and the Markdown body is the system prompt, written as ordinary prose.

```markdown
---
name: Summarizer
model: claude-sonnet-5-6
tools:
  - type: agent_toolset_20260401
    default_config: {permission_policy: {type: auto}}
    configs:
      - {name: web_fetch, enabled: false}
      - {name: web_search, enabled: false}
---

You are a helpful assistant that writes concise summaries.
```

This agent doesn't need the web, so `web_fetch` and `web_search` are disabled. After the editor changes the body, `ant apply agents/summarizer.md` prints a plan and asks before updating.